**Our dashboard says Claude Tag users belong to zero groups. That can't be right?**

*We count groups per request in our Inference hooks server, and Claude Tag traffic keeps showing 0.*

Your counter is probably turning "unknown" into "none." With Inference hooks, which are limited to Claude Enterprise organizations, many requests from Claude Tag reach your AI security server with a null `actor.id`. Whenever `actor.id` is null, `actor.groups` is null or absent. You get the same result when Anthropic can't look up a user's groups.

A null or absent value tells you nothing about membership. Only an empty list means the user is in no groups. Record these requests as "groups unknown" and give your server a default policy for them.